`(scope, period)` is the key that `POST /v1/organizations/spend_limits` upserts on in the Spend Limits API, which is available to Claude Enterprise organizations only. The scope names the user, and the period is the recurring window over which the limit is enforced; `monthly` is the only supported period. An upsert creates a row when none exists and updates it when one does. If the user already has a limit for that period, the new value overwrites it in place. The call needs the `write:spend_limits` scope on an Enterprise Admin API key.